**Q: Our scripts on a self-hosted runner call `claude -p` from inside a running session, and they were written assuming it shares the outer session's ID and transcript. How do I get that older behavior back?**

Set an environment variable on the runner. Claude Code 2.1.317 (November 3, 2026) added `CLAUDE_CODE_DISABLE_NESTED_SESSION_ID` for this case. When it is set to `1` on a self-hosted runner, a `claude -p` run started inside a session uses that session's ID and transcript, as it did in earlier versions:

```
export CLAUDE_CODE_DISABLE_NESTED_SESSION_ID=1
```

The variable was introduced for self-hosted runners, and the value to use is `1`. It needs version 2.1.317 or later.